**Worked example: paginating a 2,340-row table in a build-dashboard file**

The DOM performance guidelines of the build-dashboard skill (data plugin, Anthropic's knowledge-work-plugins repository) limit a data table to 100-200 visible rows and call for pagination beyond that. A table of 2,340 rows is far past the limit, so it needs pages. The skill gives this pattern:

```javascript
// Efficient table pagination
function renderTablePage(data, page, pageSize = 50) {
    const start = page * pageSize;
    const end = Math.min(start + pageSize, data.length);
    const pageData = data.slice(start, end);
    // Render only pageData
    // Show pagination controls: "Showing 1-50 of 2,340"
}
```

With the default `pageSize` of 50, the arithmetic runs as follows:

| `page` | `start` | `end` | Rows rendered |
|---|---|---|---|
| 0 | 0 | 50 | 50 |
| 1 | 50 | 100 | 50 |
| 46 | 2300 | 2340 | 40 |

On page 0 the function renders `data.slice(0, 50)` and the controls read "Showing 1-50 of 2,340". On page 46, `start + pageSize` equals 2350, which is past the end of the data, so `Math.min` picks `data.length` and only the last 40 rows are drawn. No page shows more than 50 rows, which stays under the 100-200 row limit.

Two more DOM guidelines from the same skill apply to a dashboard that also has charts and filters. Coordinated chart updates should use `requestAnimationFrame`. When a filter changes, only the changed elements should be updated, and the whole DOM should not be rebuilt.